A craft brewery's ordering assistant has a feature flag meant to switch off its delivery-tracking provider on weekends. The flag removes the provider's entry from the tool list but leaves its connection details in the request, and weekend requests are no longer valid.

The assistant uses the MCP connector, the beta Messages API feature for remote Model Context Protocol (MCP) servers. One of its validation rules says that every server in `mcp_servers` must be referenced by exactly one MCPToolset, the `mcp_toolset` object in `tools`. Zero references break the rule, and so do two.

The flag can drop the server definition together with its toolset. Alternatively, it can keep the pair and disable the tools inside the single toolset:

```json
{
  "type": "mcp_toolset",
  "mcp_server_name": "delivery-mcp",
  "default_config": {"enabled": false}
}
```

Different settings for different tools on one server also belong in that one toolset, under `configs`.